Tool spans in a Managed Agents self-hosted sandbox come from the Anthropic SDK instead of the API, because the sandbox is what runs the tools. The environment worker in the Python, TypeScript, and Go SDKs emits them. Getting them takes two steps:

1. In the worker's process, set up SDK tracing: install the SDK, register a tracer provider, point an exporter at your platform, and configure the options.
2. Allow network traffic from the sandbox to your observability platform or OpenTelemetry Collector.